**Since Claude Code runs in my environment, I figure there's no need to tell it about our in-house deployment and test scripts. Correct?**

That conclusion is mistaken. Anthropic's guide to CLAUDE.md files says Claude inherits your complete environment but still needs guidance on which custom tools and scripts to use. It recommends documenting them in CLAUDE.md, the project-context file, with tool names, basic usage patterns and when to invoke each one. If a tool provides help through a `--help` flag, mention that so Claude knows to check it. For complex tools, add examples of the common invocations your team uses regularly.